# How to write a first gateway.yaml for the Claude apps gateway

One YAML file, conventionally `gateway.yaml`, configures the Claude apps gateway. Anthropic's complete example configuration fills in the core blocks and leaves the HTTP tuning blocks (`access_control`, `limits`, `timeouts`, `rate_limits`) at their defaults. Copy it, delete what you don't need, and enter your own values.

1. **Set the listener.** `listen` holds `host`, `port` and `public_url`. Add a `tls` block with `cert` and `key` paths if the gateway terminates TLS itself, and omit it behind a TLS-terminating ingress. `trusted_proxies` lists your proxy's source ranges.
2. **Create the session secret.** Run `openssl rand -base64 32`, put the output in an environment variable, and reference the variable. The secret itself stays out of the file. `ttl_hours` sets how long the gateway's bearer tokens last.
3. **Connect PostgreSQL.** `store.postgres_url` points at the database. `max_connections`, `connect_timeout_seconds` and `readiness_grace_seconds` are optional, and the last keeps the readiness check passing through a database failover.
4. **Add a sign-in message if you want one.** Anyone who can reach the gateway can read `login_notice`.

```yaml
listen:
  host: 0.0.0.0
  port: 8080
  public_url: https://claude-gateway.internal.example.com

session:
  jwt_secret: ${GATEWAY_JWT_SECRET}
  ttl_hours: 1

store:
  postgres_url: ${GATEWAY_POSTGRES_URL}
  readiness_grace_seconds: 300

login_notice: This gateway is for Example Corp staff. For access questions, email it-help@example.com.
```

Two more blocks are required before the gateway can run: `oidc` for your identity provider and `upstreams` for where inference goes. Then start it:

```bash
claude gateway --config gateway.yaml
```

Boot fails if a `${VAR}` reference names an undefined environment variable.